**Pairing session transcript: wiring a ticket classifier to Claude Haiku 5.5 in Python**

Two developers reviewed this call, adapted from Anthropic's ticket routing example, inside `classify_support_request(ticket_contents)`:

```python
message = client.messages.create(
    model="claude-haiku-5-5",
    max_tokens=2048,
    output_config={"effort": "low"},
    thinking={"type": "adaptive", "display": "summarized"},
    messages=[{"role": "user", "content": classification_prompt}],
)
```

**Ines:** Where does `classification_prompt` come from?

**Tomas:** The function builds it as an f-string. It begins "You will be acting as a customer support ticket classification system" and embeds the ticket as `<request>{ticket_contents}</request>`. If we rewrite this in TypeScript, C#, Go or Java, the variable is `ticketContents`, and in PHP it is `$ticketContents`.

**Ines:** Is `low` effort enough?

**Tomas:** Claude Haiku 5.5 at `low` effort handles simple, high-volume requests such as classification, and that describes our queue.

**Ines:** What shape does the text answer take?

**Tomas:** A one-sentence summary in `<summary>` tags, then the label in `<intent>` tags. The prompt gives that order in its instructions, repeats it at the very end, and adds "Return only the summary and the intent."

**Ines:** So why did you add the `thinking` setting?

**Tomas:** It gives us a summary of how Claude reached the label. We read it from the `thinking` blocks in the response.

**Ines:** I'll make our log require one per ticket.

**Tomas:** Make it optional. Claude can skip thinking on a simple ticket, and those responses arrive without a `thinking` block, so the logging code has to accept its absence.